`phone_call_log:master` is the Zoom classic OAuth scope described as "View and manage all subaccounts' call logs." The classic OAuth scopes reference in the oauth skill of the Zoom plugin for Claude (anthropics/knowledge-work-plugins) associates it with three read APIs, Get user's call logs, Get account's call logs and Get call log details, and with two delete APIs, Delete a user's call log and Delete a user's call history.